**Can I invite someone straight in as a membership admin?**

*I know role updates are restricted in Claude Enterprise, but I figured the invite call is looser, since the person isn't a member yet.*

It is not looser. The Admin API assigns only two roles, `user` and `managed`, and that applies equally to invite creation and to role updates. `membership_admin`, `owner` and `primary_owner` are assigned in claude.ai organization settings.

Scopes differ between the two assignable roles. Invite and member `POST` requests need a key with `write:members`. Choosing `managed` needs `write:rbac_groups` on the key as well, because a managed member's permissions come from the custom roles attached to their groups.